Which meeting notes can Claude read once a meeting-notes account is linked? For Meeting.ai, a connector listed in the Claude marketplace, the answer depends on the user's account: the notes available to Claude are just those that the user's Meeting.ai account is able to access. Connecting the account does not show Claude any notes beyond that set.